A restaurant owner hiring a line cook is about to let an assistant send interview invitations. She once shrugged off a wrong hour in a daily summary and wonders whether this case calls for more care.

It does, according to the chain-seams guide in Anthropic's Small Business plugin. The guide calls a summary with the wrong hour embarrassing, but says the same time-zone bug on an outward action is not recoverable. Its examples are the `hiring-screener` skill, which sends interview invitations, and the `lead-triage` skill, which blocks call time. The reasoning is stated directly: "A candidate given the wrong interview hour is a candidate lost, and no apology fixes it."

For anything outward-facing, the guide has Claude convert the time into the owner's zone and print that zone alongside it, in the form "9:00am PT."